Running a Claude API client inside a web page risks revealing the API credentials that the client uses. To guard against that exposure, Anthropic's library for TypeScript and JavaScript leaves browser operation switched off in its default state. A developer who moves working Node.js code into a web browser should therefore expect to meet this default. The library in question is the Anthropic TypeScript SDK, installed as `@anthropic-ai/sdk`.